# How to troubleshoot a cluster with the Kubernetes Operations example skill

These steps follow the troubleshooting guide in Kubernetes Operations, an example skill belonging to the sample enterprise-devops plugin in Anthropic's plugin-dev plugin. Each symptom comes with a check, something to look for and a fix.

1. **When pods are not starting**, run `kubectl describe pod <name>`. Look for image pull errors or resource constraints, then verify the image name or increase resources.
2. **When a service is not reachable**, run `kubectl get svc` and `kubectl get endpoints`. An absence of endpoints or a wrong selector is the sign to look for, and the fix is to verify that pod labels match the service selector.
3. **When memory usage is high**, run `kubectl top pods` and find pods near their memory limit. Increase the limits or optimize the application.
4. **When pods restart frequently**, run `kubectl get pods` and `kubectl logs <name>`. Look for liveness probe failures or OOMKilled, then adjust the health checks or increase memory.

To dig further, use the skill's debugging commands. The `--previous` flag returns logs from a crashed container, the `exec` commands run commands inside a pod, and the `top` commands report resource usage.

```bash
kubectl logs <name> --previous
kubectl exec -it <name> -- /bin/sh
kubectl exec <name> -- env
kubectl top nodes
kubectl top pods
```

The skill also works through the sample plugin's kubernetes MCP server. Pods are listed with `tools.k8s_list_pods({ namespace: 'default' })`, logs are fetched with `tools.k8s_get_logs({ pod: 'api-xyz', container: 'app' })`, and a manifest is applied with `tools.k8s_apply_manifest({ file: 'deployment.yaml' })`.